"Can we get Claude Fable 5.1 for this?" asks the product lead of a podcast-editing tool on Microsoft Foundry (hosted on Azure). The tool mixes simple title suggestions with harder jobs such as restructuring an hour-long interview, and the team wants reasoning depth to follow the job.

That calls for adaptive thinking, where Claude decides per request whether to think and for how long. Microsoft Foundry (hosted on Azure) lists no Claude Fable or Claude Mythos model for it. Within Microsoft Foundry, those families appear only under the hosted-on-Anthropic option, which lists Claude Fable 5.2, 5.1, and 5 and Claude Mythos 5.2, 5.1, and 5 through the Messages API.

The team can use Microsoft Foundry (hosted on Anthropic), or stay on Azure hosting with a listed model such as Claude Opus 5.5. Either way, set `thinking` to `{"type": "adaptive"}`.